The Zoom Video SDK on Linux depends on five Qt5 libraries, according to the Qt5 dependencies guide in the Zoom plugin of Anthropic's knowledge-work-plugins repository. They are `libQt5Core.so.5`, `libQt5Gui.so.5`, `libQt5Network.so.5`, `libQt5Qml.so.5` and `libQt5Quick.so.5`. The guide specifies that the SDK needs the Qt5 libraries bundled with it and that system Qt5 should not be installed.